**Managing Linear webhooks from start to finish**

Five GraphQL operations cover webhook management in Linear, as documented by the `linear-api` skill in Anthropic's claude-tag-plugins repository. Seeing which webhooks exist takes `webhooks(first)`, and inspecting a particular one takes `webhook(id)`. A new one is set up with `webhookCreate(input: {url, teamId, allPublicTeams, resourceTypes, secret, enabled, label})`. Later edits go through `webhookUpdate(id, input)`, and a webhook that is no longer wanted is removed with `webhookDelete(id)`.